**Are `mcp_tool` hooks useless on `SessionStart`?**

*I heard Claude Code never runs MCP tool hooks on `SessionStart`. I need some setup to happen when a session launches, so what should I use?*

"Never" overstates it. Claude Code skips them only when `SessionStart` fires at launch (including with `--continue` or `--resume`), because MCP servers aren't yet available to hooks. The event fires again later in a session, after `/clear` or a compaction, and on those occasions its `mcp_tool` hooks do run. For work the session needs at launch, use a `type: "command"` hook, which runs a shell command, on `SessionStart`:

```json
{
  "hooks": {
    "SessionStart": [
      {
        "hooks": [
          {
            "type": "command",
            "command": "node",
            "args": ["${CLAUDE_PROJECT_DIR}/scripts/setup.js"]
          }
        ]
      }
    ]
  }
}
```